The grant-rfp-writer skill in Anthropic's Small Business plugin sets three checking rhythms in its opportunity-sources reference. High-volume commodity feeds such as DIBBS, the Defense Logistics Agency bid board, are checked daily because speed is the entire advantage. Grants and most contracting are checked weekly, since grant cycles are slow. Agency forecasts are reviewed quarterly, which the reference says is enough to catch them and get ahead of a solicitation.